**I heard skills in Claude Managed Agents require a Claude 5 model. Our agents run on Haiku 4.5 and Sonnet 4.6, so are we shut out?**

You aren't. Both models are supported, under the IDs `claude-haiku-4-5-20251001` and `claude-sonnet-4-6`. Skills in Claude Managed Agents (beta) work with six Claude 4-generation models in total, and the remaining four are Opus versions: `claude-opus-4-8`, `claude-opus-4-7`, `claude-opus-4-6`, and `claude-opus-4-5-20251101`.

Copy the IDs exactly. The supported IDs for Haiku 4.5 and Opus 4.5 end in a date, while those for Sonnet 4.6, Opus 4.6, Opus 4.7, and Opus 4.8 have no date suffix.